**What can be missing from the Agent SDK init message**

Code that reads session setup details in the TypeScript Agent SDK must allow for eight fields being absent: `agents`, `betas`, `capabilities`, `effort`, `fast_mode_state`, `fast_mode_disabled_reason`, `plugin_errors` and `terminal_slash_commands`. Everything else on the init message is required: the identifying `type`, `subtype`, `uuid` and `session_id`; the settings `apiKeySource`, `claude_code_version`, `cwd`, `model`, `permissionMode` and `output_style`; and the lists `tools`, `mcp_servers`, `slash_commands`, `skills` and `plugins`, the last holding `{ name, path }` objects. The type that draws this line is `SDKSystemMessage`.

```typescript
import { query } from "@anthropic-ai/claude-agent-sdk";

for await (const message of query({ prompt: "Hello" })) {
  if (message.type === "system" && message.subtype === "init") {
    console.log(message.tools);        // required
    console.log(message.agents ?? []); // optional
  }
}
```